**Agent SDK, TypeScript: which of my messages does a given result answer?**

Tag the messages yourself and read the tags back. Set a `uuid` on each user message that your async generator yields to `query()`. When a result message arrives, which is the message of type `result` that Claude sends at the end of each response, read its `user_message_uuids` field to find the messages it answers.

Counting results is unreliable for this in a streaming-input session, because messages pushed while Claude is responding can share one response. Two sent messages may then correspond to a single result, and `user_message_uuids` is what lets you pair them up.